Copy an event ID from the log, paste it into a script, run the script, repeat. An infrastructure engineer at a car rental company has done this all afternoon while trying out a log-cleanup agent whose shell commands each need her go-ahead.

Claude Managed Agents (beta) lets her answer from the terminal with a CLI command:

```bash
ant beta:sessions connect
```

A confirmation request arises when a tool call evaluates to `ask`, either under the `always_ask` permission policy or under `auto` when the server reaches no determination. `ant beta:sessions connect` shows the waiting call, and when she allows or denies it, the command sends the `user.tool_confirmation` event on her behalf. That is the same event her script was building by hand, so the interactive route replaces the copying of IDs while she tests the agent.